**Q: Typing `ant` commands all day is tedious. Could an assistant handle my Claude API resources if I describe the job in English?**

Yes, Claude Code can do that. It runs the `ant` CLI on your behalf, so you state what you want in plain language and it operates on your Claude API resources directly. You might ask it, for instance, to list your recent agent sessions and summarize which ones errored.

There is one prerequisite: the `ant` CLI must already be installed and authenticated. Once both are done, you make the request in Claude Code and it issues the `ant` commands that the task calls for.